**`flagged-messages` is the only CLI profile on my machine. How do I log out when there's nothing to switch back to?**

Run `ant auth logout --all`. If you had another profile, you would run `ant auth logout --profile flagged-messages` and then switch back to the previous one.

The cleanup matters because of what sign-in does on Claude Platform. This command gets the token for reading flagged messages through the beta Safety Cases API:

```bash
ant auth login --profile flagged-messages --scope flagged_messages:read
```

It also makes `flagged-messages` the active profile for every client on your computer. That profile's token can do nothing except read flagged messages, so any other request that uses it fails. Log out once you finish reading the Safety Case's messages.